Dmitri, a backend developer, tries to install Claude Code and sees curl fail with a write error. The number in the message, and what curl was doing at the time, select the fix.

He ran the piped form, in which the download goes straight into bash:

```bash
curl -fsSL https://claude.ai/install.sh | bash
```

For `curl: (56) Failure writing output to destination`, or for `curl: (23)` from a `curl ... | bash` command like this one, he should check connectivity or use an alternative installer. The installer downloads from `downloads.claude.ai`, which he can test on macOS or Linux:

```bash
curl -sI https://downloads.claude.ai/claude-code-releases/latest
```

A `200` status on the first line means the server was reached.

Code 23 has another fix when curl is saving `install.cmd` or an apt signing key. For `curl: (23) client returned ERROR on write` or `curl: (23) Failure writing output to destination` there, download to a folder you can write to.